A developer at a dental practice is automating appointment entry in an old desktop scheduler. Claude sometimes sends a click her code can't carry out, and she assumed the library would catch it first.

She is using the computer toolset, in beta in the Claude Python and TypeScript SDKs. With it she writes a driver, the class that operates the desktop. The SDK should not be relied on to check a call's input, so her driver has to check each field it uses. When a call can't run, the driver raises `ToolError` in Python or throws it in TypeScript. Claude reads that message and can send a corrected call.

```python
from anthropic.tools import ToolError

def check_point(coordinate: list[int]) -> None:
    x, y = coordinate
    if not (0 <= x < 1280 and 0 <= y < 720):
        raise ToolError(f"[{x}, {y}] is outside the 1280x720 screenshot")
```